Argo CD removal of an old Claude Enterprise MCP tunnel install marked "This is a beta tunnel" has three parts. Turn off automated sync first. Next, run the scale and wait commands, leaving out `helm uninstall` and the `&&` before it:

```bash
kubectl -n mcp-tunnel scale deployment/mcp-tunnel --replicas=0
kubectl -n mcp-tunnel wait --for=delete pod --timeout=330s \
  -l app.kubernetes.io/instance=mcp-tunnel,app.kubernetes.io/component=gateway
```

When the pods are gone, delete this install's Application. Use the old install's own name, `mcp-tunnel` by default, since `mcp-tunnel-3` is the new install.